Restoring a self-hosted Claude Managed Agents backup discards from the live deployment everything that clients wrote since the backup started, but those records survive in a separate database. They last until an operator drops it, and that deletion is permanent. Hold off while there is any doubt about needing them. The database to look for carries the suffix `_upgraded`.